**Worked example: cleaning up Claude Tag's memory after a team change**

A team has used Claude Tag in its channel for some time. Along the way Claude has written memory notes, the notes it can draw on in later threads. It adds them on its own whenever it learns something that should outlast the current thread, such as a preference, a convention, an owner, or a correction. Because notes keep accumulating while the organization changes, some go out of date. In this team, billing bugs have moved from Sam to Priya, and the weekly export report has been retired.

A team member begins by asking what Claude has picked up:

```
@Claude what do you remember about this channel?
```

Suppose two entries need attention. One names Sam as the owner of billing bugs, which is now wrong. The correction pattern is `@Claude remember for this channel: [corrected version]`, so she writes:

```
@Claude remember for this channel: Priya owns billing bugs now
```

The other describes the retired report, which is stale and has no replacement. The pruning pattern is `@Claude that's outdated, forget the entry about [topic]`:

```
@Claude that's outdated, forget the entry about the weekly export report
```

Anyone in the channel can ask Claude to add, correct, or remove a note, and Claude can be asked to show or update notes at any time.

Owners of the Claude organization have a second route. In Claude Tag's admin settings on claude.ai, they can view, edit, and delete a channel's notes as well as the workspace notes, which are the memory notes that apply across the whole workspace.